`model` is an object, not a plain string, in the example response of List Agent Versions, a beta Managed Agents endpoint of the Claude API. It has `id`, `effort` (itself an object), `inference_geo` and `speed`. The same agent version's `execution_identity` is an object whose `type` is `service_account`.

```json
"execution_identity": {"type": "service_account"},
"model": {
  "id": "claude-opus-5-5",
  "effort": {"type": "low"},
  "inference_geo": "inference_geo",
  "speed": "standard"
}
```